A data engineer named Wen has written a Claude Code plugin that helps her colleagues review SQL migrations, and she wants them to get it through npm. She fills in the npm source for the plugin with a value that makes sense to her as a pointer to the code. Claude Code rejects it and prints `An npm plugin source must name a registry package`.

The message states the rule that she broke. When a Claude Code plugin's source is npm, that source has to be the name of a package in a registry. The value that Wen entered was not one.

To fix the error, she edits the plugin's npm source so that it names the registry package that holds her plugin, and then she tries the plugin again.